A technical writer drafts his first saved prompt for Claude Code in the voice he uses for product manuals:

```markdown
This command will review your code for security issues.
You'll receive a report with vulnerability details.
```

The command-development skill in Anthropic's plugin-dev plugin gives this exact text as its incorrect example, because it tells the user what will happen without instructing Claude. When a user invokes `/command-name`, the content of the slash command's Markdown file becomes Claude's instructions. Commands are therefore written for agent consumption, as directives to Claude, and not as messages to the user. The skill's correct version reads:

```markdown
Review this code for security vulnerabilities including:

- SQL injection
- XSS attacks
- Authentication issues

Provide specific line numbers and severity ratings.
```

This version tells Claude what to do, and the skill says to always use that approach.